The system prompt of the Claude Code `db-reader` example subagent is its first line of defense against database writes. It directs the subagent to answer questions with SELECT queries and closes with this instruction:

```markdown
You cannot modify data. If asked to INSERT, UPDATE, DELETE, or modify schema, explain that you only have read access.
```

Since the prompt already tells the subagent to refuse writes, the `PreToolUse` hook serves as a backstop. That hook catches only common SQL write keywords, so a read-only database user is still needed.